A developer who wants as many tokens as possible from a Claude API request does not need to work out how large the input is beforehand. Anthropic made this possible on September 29, 2025 by adding a new stop reason, one of the values that explain why a response stopped. The value is `model_context_window_exceeded`.